**`version` in a workflow's predefined `agent` entry**

The `version` attribute under `multiagent.multiagent_20261001.workflows.enabled.predefined_agents.agent`, in the Anthropic Terraform provider's `anthropic_beta_agent` resource, selects which version of the referenced agent is used. When omitted, it stays at the version that was latest when the agent was added. Removing it keeps the current version. An omitted version moves to the latest when `id` changes or when the entry's position in the list changes. Setting it to the agent's own `version` makes the entry follow new versions.

```terraform
predefined_agents = [{
  agent = {
    id      = anthropic_beta_agent.example_beta_agent.id
    version = anthropic_beta_agent.example_beta_agent.version
  }
}]
```